Dan needs a certificate file on a machine in his runners' network to test the connection to the team's proxy VM, and he is about to copy all of `/etc/agent-proxy` to save time. With Claude Code's self-hosted Agent Proxy (public beta), that would move private keys off the VM.

The proxy's CA script installs five files in that folder (`DEST`), with `OWNER` set to `agent-proxy`:

```bash
install -m 644 interception-ca.crt serving-ca.crt "$DEST"
install -m 600 -o "$OWNER" -g "$GROUP" tls.key interception-ca.pem "$DEST"
install -m 644 tls.crt "$DEST"
```

`interception-ca.crt`, `serving-ca.crt` and `tls.crt` have mode 644. `tls.key` and `interception-ca.pem`, which joins the interception certificate authority's key with its certificate, have mode 600 and belong to `agent-proxy`. Those two stay on the proxy's VM. No file copied off the VM may contain `PRIVATE KEY`. For the listener test, Dan copies only `serving-ca.crt`.